`subscription_type` is one of the seven dimensions on a Claude Code Analytics API record. It passes along the subscription type reported with the usage, which is `enterprise` or `team`. When no subscription type exists, the field holds `null`. These fields, taken from an example record returned by this Admin API, show the empty case:

```json
"customer_type": "api",
"terminal_type": "vscode",
"subscription_type": null
```